Setup scripts for Claude Code cloud sessions are configured in the environment dialog at claude.ai/code, and for shared environments on the **Cloud environments** admin page. SessionStart hooks live elsewhere, in a settings file such as the repository's `.claude/settings.json`. A SessionStart hook placed in the user-level `~/.claude/settings.json` stays on your machine, so cloud sessions don't run it.